A cloud engineer at a travel startup uses Claude Platform on AWS. She wants a Workspace encrypted with an AWS KMS key that lives in a separate AWS account, and she is unsure what value identifies the key.

She attaches it with the Update Workspace endpoint, `POST /v1/organizations/workspaces/{workspace_id}`, through the `external_key_id` body parameter, which selects a customer-managed encryption key (CMEK). On Claude Platform on AWS, the value for an AWS KMS key is the key's ARN. The organization's own key must be a single-Region key in the same Region as the Workspace. Since her key is outside the Workspace's AWS account, it can be attached only by updating an active Workspace.

Two general conditions also hold: CMEK must be enabled for the organization, and the field is write-once, so an attached key cannot be detached or replaced.